A data analyst named Ngozi builds a dashboard tile titled "uploads checked this month" for her publishing house's Claude projects. She counts each record that gives no reason for a skipped check as a checked one, and the tile shows nearly 100 percent.

That count is unsound. In the Compliance API activity feed (`GET /v1/compliance/activities`), the `claude_project_document_uploaded` and `claude_project_document_updated` activities have a field, `inference_hooks_not_checked_reason`, that says why content was stored with no verdict from the Inference hooks endpoint. The field is absent when the content was checked, but absence does not prove that a check ran. It is also missing:

- in shadow mode,
- when the Inference hooks rollout percentage left the content out,
- where no check applies to the upload,
- on records from before the field existed.

Ngozi renames the tile "uploads with a recorded not-checked reason" and counts only records that carry a value.